**Q: I'm rolling out `OTEL_RESOURCE_INCLUDE_HOST=1` to all our developers through managed settings. I assume Claude Code pops up something telling them their machine is now identified, so I can skip the announcement?**

Send the announcement, because Claude Code won't do it for you. When an administrator sets `OTEL_RESOURCE_INCLUDE_HOST=1` in managed settings, the people working on those machines see no notice from Claude Code.

Your message should explain that Claude Code's OpenTelemetry export now includes two resource attributes that are off by default: `host.name`, the machine's name, and `host.id`, the machine's ID. Both matter to the individual user, since a host name often has a person's name in it and `host.id` is a lasting identifier for that computer.